**How do I send an email from an action handler, tell the user, and hand back the message ID?**

The payment reminder template in the email-agent demo (claude-agent-sdk-demos repository, v2 Actions specification) does all three in TypeScript. A handler is the async function that runs a one-click action, and its `context` argument, an `ActionContext`, supplies the capabilities:

```typescript
const result = await context.sendEmail({
  to: acmeEmail,
  subject: `Payment Reminder: Invoice ${invoiceNumber} - ${daysPastDue} Days Past Due`,
  body
});

context.notify(`Payment reminder sent to ACME Corp for ${invoiceNumber}`, {
  type: "success",
  priority: "normal"
});

return {
  success: true,
  message: `Payment reminder sent to ACME Corp for ${invoiceNumber}`,
  data: { messageId: result.messageId, invoiceNumber }
};
```

`context.sendEmail` is awaited and resolves to an object with `messageId`. `context.notify` raises a success notification at normal priority. The returned object then carries the message ID and invoice number in `data`.